A university data-catalog agent creates a query tool for each dataset that a researcher opens and never withdraws any. Weeks into one conversation, requests start returning a 400 error with `error.details.error_code` set to `available_tools_limit_exceeded`.

Claude Platform's Messages API caps tools defined after the first user message, such as `tool_definition` objects in a system message's `tool_addition` blocks. After any message, at most 10,000 of them may be available, and the definitions still available may total at most 4 MB (4,194,304 bytes). Crossing either line produces the error.

Both caps count what remains available, so the agent can withdraw finished datasets' tools with `tool_removal` blocks as it goes. The same code also appears for more than 10,000 available deferred tools or rendered tool text above 4 MB. Defining tools in a message is in beta, under `inline-tools-2026-09-15`, on supported models such as `claude-opus-5-6`.